Kofi teaches at a language school whose staff share a Claude Team plan. He has found a flashcard app that accepts Claude accounts for login, and he wants to know where the sign-in takes place for someone on his plan.

The place to go is the app's own website. Signing in to other apps with Claude, currently in beta, lets users on Team plans sign in on an app's site with their Claude account. Once Kofi does so, the flashcard app receives an ID and when and how he last logged in to Claude, plus his name and email address if it asks for them. It doesn't receive his chats, projects, files, or memory. If the school requires single sign-on (SSO), Kofi still logs in to Claude through it.